**Q: How many tokens is an image on the Claude API? Formula, please.**

An image costs `ceil(width / 28) * ceil(height / 28)` visual tokens. Divide each pixel dimension by 28, round each result up, and multiply. In Python:

```python
import math

def visual_tokens(width, height):
    return math.ceil(width / 28) * math.ceil(height / 28)

visual_tokens(1456, 819)  # 52 * 30 = 1560
```

Each side is rounded up separately, so a single extra pixel past a multiple of 28 adds a whole row or column to the count. The result is also what gets compared with the model's token limit when Claude decides whether to downscale: 4784 visual tokens for Claude 4.7 and later models, 1568 for all other models.